"N PRs, all merged" is the single row that replaces the individual entries of a stage once all of that stage's pull requests have landed. The done rows of the status page come from recently merged PRs, retrieved by passing `--state merged --json number,title,url,mergedAt --limit 40` to the GitHub CLI command `gh pr list`. Both the query and the summary row are specified for PR-driven projects in the project-artifact skill, published in anthropics/claude-plugins-official.